A language-tutoring app has backend clients that talk to the company's own agent servers. After an upgrade, the developers added the `self-hosted-2026-12-01` beta to those clients. The servers are now going back to 0.17.0, and the rollback plan covers only server files.

The plan is missing a client change. Self-hosted Claude Managed Agents releases 0.17.0 and earlier can refuse the `self-hosted-2026-12-01` beta, so clients that still carry it may be turned away by the old release.

The fix is to take that beta out of the clients, and to do it while they're stopped. For the tutoring app, the team edits each client during its downtime so that none of them comes back up with `self-hosted-2026-12-01` still in place. The same step applies when the destination is any release older than 0.17.0.